`latency-optimize`, the claude-api skill's workflow for reducing time per completed task in a Claude API application, can hand work over instead of doing everything itself. It has four handover targets: `build-eval`, `prompt-audit`, `hillclimb` and `preserved-thinking-migration`. A handover does not carry blanket permission with it. When the user says yes to one of these other workflows, that yes only starts it, and its sign-offs and billed runs need separate approval.